Two things matter when asking how retention works for a Claude turn that is paused and then continued in another Messages API request. One is the model, whose data retention requirements stay in force. The other is the feature that does the continuing, and it qualifies for zero data retention, abbreviated ZDR. That feature is the Resumable Messages beta, which carries a turn forward with a resumption token.